**Command to close a gap in regulatory-legal?**

Use `/regulatory-legal:gaps` with `--close` and the gap ID, followed by a Resolution note describing what was done. This is Mode 3 of the gap-surfacer skill in Anthropic's regulatory-legal plugin:

```
/regulatory-legal:gaps --close GAP-001
Resolution: "Policy updated v2.3, approved [date]"
```

The skill updates the gap's status to closed and records both the resolution and the close date in the tracker. `GAP-001` is an example ID, so substitute your own. If the plugin config lists your Role as Non-lawyer, a gate comes first: Claude is told to ask whether you have reviewed the closure with an attorney and not to mark the gap closed without an explicit yes.